**Timeline: one trip booked with LetsFG**

This timeline follows a traveller who needs both a flight and a hotel and uses LetsFG, a travel plugin for Claude. The stages reflect how LetsFG describes its service.

**Before choosing.** LetsFG checks the history of a flight. It looks at the on-time record across the flight's last 14 departures and at how frequently the flight is cancelled.

**At the decision.** The traveller picks a flight, and LetsFG sends one e-mail with an Approve button. Up to this point nothing has been bought. LetsFG states that no booking happens without that click.

**After Approve.** A LetsFG booking agent purchases the ticket in the traveller's own name, then sends the confirmation.

**The following 24 hours.** The hotel has to wait. LetsFG treats flights and hotels as separate bookings and does not sell them as a package. After one is booked, the other becomes bookable 24 hours later. The rule works in either order, so a traveller who books the room first waits the same period for the flight.

**A day later.** The traveller can now book the hotel. The same approval applies: an Approve click in an e-mail from LetsFG, after which a booking agent buys the room and confirms it.

**After booking.** LetsFG keeps track of delays and cancellations. It sends rebooking options and checks the traveller's compensation.